# Decision Guide: Picking Tone Levels in Brand Voice

The brand-voice-enforcement skill in Brand Voice, a Tribe AI plugin for Claude Cowork, describes tone (how a brand speaks in a given moment) with three independent dimensions: formality, energy and technical depth. Its Tone-by-Context Matrix combines all three for each content type. These questions help in choosing a level on each.

## How formal should the language be?

- Choose **High** for proposals, RFPs and enterprise comms. It shows in complete sentences, industry terminology and a structured format.
- Choose **Medium** for most emails, presentations and blog posts. The writing is clear and professional but conversational.
- Choose **Low** for social media, internal comms and Slack, where casual language and contractions appear and personality shows through.

## How much energy should it carry?

Energy has four levels, one more than the other two dimensions.

- **High** suits product launches, cold outreach hooks and social media, and uses active verbs and short sentences.
- **Medium** keeps a steady pace for discovery content, follow-ups and case studies.
- **Warm** is empathetic and supportive, for customer success, objection handling and bad news.
- **Low** is measured and deliberate, for legal language, policy docs and sensitive topics.

## How much technical detail belongs?

- Technical audiences, implementation proposals and API docs get **High**: technical terminology, architecture details and specs.
- Mixed audiences, product demos and mid-funnel content get **Medium**, with industry terms explained when needed.
- Executive audiences, cold outreach and social media get **Low**, which is outcome-focused, puts benefits over features and uses no jargon.